Noor asks Claude Code to hand research and test runs to subagents, helper agents that can work in the background while the main conversation continues. She remembers them coming back with half-finished work because a tool they needed had been refused without anyone asking her.

Claude Code 2.1.186 (June 22, 2026) changed that. Background subagents began surfacing their permission prompts in the main session instead of being auto-denied. The dialog shows which agent is asking, which helps when several are running at once.

On 2.1.186 or later, Noor stays in her main session and answers the prompt when it appears. If she does not want to allow a request, she presses Esc, which denies just that tool.